A manufacturing software vendor writes provisioning code that gives each product team's Claude workspace its own throughput caps. One division uses Claude Platform on AWS, and the developer intends to run the same cap-setting step there.

That step needs to be left out for the division. Setting workspace rate limits through the Rate Limits API is not available on Claude Platform on AWS. The operation in question is the Admin API request that sets or clears a workspace's overrides, its own values in place of the organization's, for one rate limit group:

```
POST /v1/organizations/workspaces/{workspace_id}/rate_limits/{rate_limit_id}
```

In the Python SDK, the same operation is `client.organization.workspaces.rate_limits.update`. The vendor's code should check which platform a workspace belongs to and skip this call for Claude Platform on AWS.